Setting the encryption key for `eu`, removing the one for `us` and leaving other regions alone fits in one Claude API request. An External Key ID beginning `ekey_` assigns a key, `null` takes it away, and regions not listed are unchanged. The customer-managed encryption key control cannot stay on with no key in any region. In the beta Update Google-Managed Project Data Controls endpoint, `cmek` with `type: "enabled"` switches the control on or edits its keys through the optional `external_key_ids` map.

```json
{
  "cmek": {
    "type": "enabled",
    "external_key_ids": { "eu": "ekey_01SDCCSbTxrXDpWc1phhtcfK", "us": null }
  }
}
```